**Briefing: What the RevenueCat Plugin Connects To and How Its Agents Are Started**

**Subject.** The RevenueCat plugin appears in the Claude marketplace at claude.com/marketplace/plugins/revenuecat. Developers use it to manage their RevenueCat in-app purchase backend from inside Claude Code, on iOS, Android, and Web platforms.

**Connection.** OAuth is the means by which the plugin connects to the RevenueCat MCP server. The plugin's listing says that the result is "full control over projects, apps, products, entitlements, offerings, and webhooks without leaving your development workflow."

**Starting a project.** Asking "help me set up RevenueCat from scratch" launches the Project Bootstrap agent, one of the plugin's specialized agents for more involved tasks. Two pieces of information drive it: the user's platforms and the user's monetization model. From these it automates the full project setup, creating apps, products, entitlements, and offerings in the correct dependency order.

**Debugging a project.** Saying "my users can't restore purchases on Android" engages a different agent, Troubleshooting, which systematically diagnoses subscription and purchase issues. It checks four areas:

1. Product configuration
2. Entitlement wiring
3. Webhook setup
4. Platform-specific gotchas, such as iOS 18.x StoreKit bugs

**How the two agents relate.** Both example prompts are ordinary sentences. Products and entitlements appear in the work of each agent: Project Bootstrap creates them during setup, and Troubleshooting examines how they are configured and wired when diagnosing an issue.